**Runbook: creating and verifying a scheduled Managed Agents job**

*Scope.* This runbook covers deployments in Claude Managed Agents (beta). A deployment fires agent sessions on a schedule. The Python and TypeScript method is `client.beta.deployments.create`, and the SDK sets `anthropic-beta: managed-agents-2026-04-01` automatically.

**Step 1. Submit the body.** The weekly scan serves as the template:

```json
{
  "name": "Weekly compliance scan",
  "agent": "agent_abc123",
  "environment_id": "env_abc123",
  "async_tools": { "type": "enabled" },
  "initial_events": [
    { "type": "user.message", "content": [{ "type": "text", "text": "Run the weekly compliance scan." }] }
  ],
  "schedule": { "type": "cron", "expression": "0 20 * * 5", "timezone": "America/New_York" }
}
```

Substitute your own IDs, message text and schedule.

**Step 2. Confirm the timing.** Open the response and find `upcoming_runs_at` under `schedule`. Those are the next fire times. Compare them with the times the job's owner expects.

**Step 3. Record the state.** Note `status` and `paused_reason`, which arrive in the same response.

**Step 4. Decide on a spending cap.** The template has no `budget`, the hard cap on a session's list-priced spend. On a deployment this omission is recoverable, because a budget can be added where none exists and added again after it has been cleared.

**Caution for manual runs.** Operators who start a session directly through CreateSession face a stricter rule. A session's `budget` can be set only in the create call. Session update is able to change or remove an existing budget and is never able to add one, so include it from the start.